`sub`, inside a Google identity token, holds the service account's numeric unique ID, a number Google never reuses. Its companion claim `email` holds the readable service account address. An Anthropic federation rule, which admits the workload to the Claude API under Workload Identity Federation, should match both. Look up the `sub` value with this command, substituting the email of your workload's own service account:

```bash
gcloud iam service-accounts describe inference-worker@my-project.iam.gserviceaccount.com --format='value(uniqueId)'
```